`rateChatsEnabled` controlled the feedback buttons under Claude's replies in third-party (3P) deployments of Claude Desktop, starting with v20.10192.0 on 2026-12-29. Setting it to `false` removed the Good response and Bad response buttons. It did not stop telemetry in general: the organization's telemetry collector still got the app's other events.